Code that attaches the preserved-thinking control to all outgoing Claude Messages API requests will break on those that have thinking turned off. No choice of model avoids it: the response is a 400 whichever Claude model is named, even with the `thinking-binding-controls-2026-08-01` beta header in place. The cause is the pairing of a `block_binding` object with thinking type `"disabled"`, so such requests need either the object left out or a thinking type that allows it.